Ori Eldarov is the CEO and founder of OffDeal, an AI-native investment bank that helps founder-led businesses sell their companies. In Anthropic's case study on the firm, he described its unusual staffing: "I think we're the only investment bank in the world that has more engineers than bankers." He gave the headcount at the time as well: "We have 5 engineers and 4 bankers right now." The claim to be unique is his own stated belief.